Claude Platform on AWS and Claude in Microsoft Foundry turn token usage into a marketplace charge in four steps. Anthropic first rates the usage in USD at the standard per-model, per-feature rates, which match Claude's model pricing table. It then applies any negotiated discount, converts the result to Claude Consumption Units (CCUs) at $0.01 USD per CCU, and reports the CCU quantity to AWS Marketplace or the Azure Marketplace respectively.